How much output does the runner of a new `/claude-api build-eval` eval need while only one version of the Claude app exists? Files that document an edit (`change.md`, `change.patch` and before/after snapshot pairs) can wait until a developer or `/claude-api hillclimb` adds a second variant in `v1/`. Until that moment, the `baseline` directory is complete with per-case scores and transcripts, stored in `results.jsonl` and `traces/`.